**Q: Our #ask-it channel in Slack is a mess. People post questions all day and somebody has to sort through them. Can Claude take over some of that?**

Yes. Claude Tag can triage a Slack intake channel such as #ask-it, #design-requests or #legal-help. You set it up by pasting two messages into the channel, in order: one gives Claude a standing role, and the other schedules a weekly rollup.

After that, when someone tags `@Claude` on a request, Claude replies in the thread. It answers what it can, flags duplicates of things already reported, and routes the rest to an owner. The weekly rollup arrives as a top-level post in the same channel and sweeps up anything that wasn't tagged.